**I teach an intro course and I'm worried students would just hammer the hint button until the answer falls out. Can an instructor stop that in Pensive?**

Pensive's platform includes AI policy settings that the instructor controls, and one of them addresses this. Co-founder Yoonseok Yang explained: "Instructors can require students to explain their thought process before getting hints." The rule applies when the setting is enabled. In that case, Yang said, "If students press the hint button repeatedly without explaining their approach, Claude insists they show their work first." This is his account of behavior inside Pensive, whose case study from Anthropic names Claude 3.5 Sonnet and Claude 3.7 Sonnet as models the company adopted. The case study presents the feature as a way to ensure students develop critical thinking skills.